**Q: I paste tables from Excel into Claude Desktop all day, and I heard the bug with the μ sign is fixed. Can I stop double-checking?**

Keep checking, because the fix was partial. Claude Desktop v20.10192.0 (2026-12-29) improved pasting from Word, Excel, PowerPoint, and web pages, so symbols such as μ stayed right in many more cases than before. It didn't cover every case: some pastes could still change a symbol, and the release notes gave the example of 25 μg turning into 25 mg.

That swap is easy to miss because the result still looks like a valid quantity. After you paste from one of those programs or from a web page, compare units and doses in the message with the original before you send it.